**Q: Does it help to have a few designated people lead a Claude Cowork rollout? That's been my hunch.**

Betty Woods, Scaled Success Lead for Global Programs at Miro, thinks so; she called it her number one piece of advice in Anthropic's Q&A on Claude Cowork. She recommends nominating a few champions within the team to lead the charge. She gave them three jobs: staying on top of updates, filtering down what the team actually needs to know, and acting as a first line of defense for questions. With dedicated people in that role, she said, adopting a powerful new tool feels a lot less overwhelming.